**Q: A Prefect run has been hanging for an hour. Can Claude's Prefect plugin help figure out why, or is it only good for runs that actually failed?**

It covers stuck runs too. According to its Claude marketplace listing, the Prefect plugin is meant for diagnosing runs that are failed, late, or stuck, so a hanging run falls within its stated purpose. The same plugin can review the health of your workspace and your workers, which is worth checking when a run isn't moving, and it can search current Prefect documentation and release notes for relevant guidance. Keep in mind that the hosted tools are read-only: Claude can investigate the run in Prefect Cloud with them, but any fix has to be made by other means.